A luxury hotel's concierge assistant, written in Ruby, sometimes says "let me" while it looks up bookings, and the brand manager prefers "allow me". Marisol, the developer, has been restarting the whole conversation with extra instructions whenever she spots the phrase.

No restart is needed. The Anthropic Ruby SDK's beta tool runner (`client.beta.messages.tool_runner`), which executes Claude's tool calls and continues the conversation automatically, has `#feed_messages` for injecting your own messages mid-conversation to guide it. Marisol calls it inside an `#each_message` block, which processes each message after Claude responds:

```ruby
runner.each_message do |message|
  if message.content.grep(Anthropic::Models::Beta::BetaTextBlock).any? { |block| block.text.include?("let me") }
    runner.feed_messages({role: :user, content: "Say 'allow me' instead"})
  end
end
```

The injected message is a hash with a `role` and `content`, the same shape as the runner's initial messages.